**I'd rather not write a refresh loop for SPIRE tokens in my Claude API client. Is there a tool that keeps a current one on hand?**

Use spiffe-helper. It is a sidecar utility that connects to the SPIRE Agent socket, requests a JWT-SVID (SPIRE's signed workload identity token) for the audience you specify, and writes it to a file. Before that token expires, it fetches a new one.

For Workload Identity Federation with the Claude API, the audience is always `https://api.anthropic.com`. The refreshing matters because SPIRE's built-in default lifetime for a JWT-SVID is 5 minutes. Daemon mode is the helper's default, although you can state it explicitly with `daemon_mode = true` in `helper.conf`.